**Handling no reply and server failure with one check**

A missing reply and an API failure leave a booking tool in the same position, since the room may already be reserved in both cases. A Python MCP tool can treat them together by setting `response = None` when the request fails, then testing both conditions at once:

```python
try:
    response = ...  # use await api.post() to send the booking
except httpx2.RequestError:  # the API didn't reply
    response = None

if response is None or response.status_code >= 500:
    raise ToolError(
        "The booking may or may not have gone through. "
        "Do not retry or book another room. Ask the person to check."
    )
```

This is the body of `book_room`, a fictional MCP Python SDK (version 2) tool decorated with `@mcp.tool(annotations=ToolAnnotations(read_only_hint=False, destructive_hint=False))` to tell Claude it adds data.